Overriding the region of a Haiku or Fable model in Claude Code on Google Cloud's Agent Platform means getting the word order of the environment variable right. Claude 3.5 Haiku puts the version first, in `VERTEX_REGION_CLAUDE_3_5_HAIKU`. The newer Haiku models reverse that: Claude Haiku 4.5 uses `VERTEX_REGION_CLAUDE_HAIKU_4_5`, and Claude Haiku 5.5 uses `VERTEX_REGION_CLAUDE_HAIKU_5_5`. Fable models also lead with the family name, giving `VERTEX_REGION_CLAUDE_FABLE_5` for Fable 5, `VERTEX_REGION_CLAUDE_FABLE_5_1` for Fable 5.1, and `VERTEX_REGION_CLAUDE_FABLE_5_2` for Fable 5.2.